Next year's maintenance calendar for a marina's berth-reservation system is half drafted. Its developer wonders whether the software linking Claude to the reservation tools could fall out of vendor support overnight, and has pencilled in a precautionary reinstall every month.

For MCP tunnels in Claude Enterprise, the support floor is stated as a Helm chart version. Anthropic supports chart 3.0.0 and every later chart, along with the images that belong to those releases. Nothing older than 3.0.0 is covered. The minimum can rise, but Anthropic gives notice before raising it, so the monthly reinstall can be replaced by an upgrade planned around that notice.

On an install made with `helm`, this command shows the chart version to compare with 3.0.0:

```bash
helm list -n mcp-tunnel
```

On Docker Compose, the image digests in the deployment directory's `.env` file identify the release.